**SAFE_DIVIDE, DIV0, DIV0NULL, TRY_DIVIDE and NULLIF**

`SAFE_DIVIDE(a, b)` is BigQuery's safe-division function, and the SQL dialect reference in the data-context-extractor skill (data plugin, Anthropic's knowledge-work-plugins repository) says it returns NULL instead of an error. For Snowflake the reference lists `DIV0(a, b)`, which returns 0, and `DIV0NULL(a, b)`, which it describes as returning NULL. The other dialects are listed as follows; MySQL's approach is marked as manual.

```
Databricks/Spark SQL:  TRY_DIVIDE(a, b)  or  a / NULLIF(b, 0)
PostgreSQL/Redshift:   a / NULLIF(b, 0)
MySQL:                 IF(b = 0, NULL, a / b)  or  a / NULLIF(b, 0)
```